# Worked example: calling a Microsoft Foundry deployment with `ant`

A developer has a resource named `my-resource` in Claude in Microsoft Foundry and wants to message it with `ant`, the Claude Platform CLI.

She names the resource, supplies an API key from the Foundry portal, and sends a request:

```sh
export ANTHROPIC_FOUNDRY_RESOURCE=my-resource
export ANTHROPIC_FOUNDRY_API_KEY=...
ant messages create \
  --max-tokens 1024 \
  --message '{role: user, content: "Hello, Claude"}' \
  --model claude-opus-5-6
```

The request goes to `my-resource`; the `--foundry-resource` flag could have named it too. On Foundry, `--model` expects a deployment name. Her deployment kept the default name, which is the model ID, so `claude-opus-5-6` is correct. The unquoted `role` and `content` keys parse because structured flags such as `--message` take relaxed JSON or YAML.

Later she switches from the key to Microsoft Entra ID by setting an access token:

```sh
export ANTHROPIC_FOUNDRY_AUTH_TOKEN="$(az account get-access-token --resource https://ai.azure.com --query accessToken -o tsv)"
```

`ant` does not renew this token, so she reruns the line whenever it expires.

Finally she needs requests to go to a different URL. `--base-url` and `ANTHROPIC_BASE_URL` would have no effect, because Foundry credentials are sent only to the resource, and `ANTHROPIC_CUSTOM_HEADERS` is not applied either. She sets the Foundry base URL in place of the resource, including the `/anthropic` path:

```sh
unset ANTHROPIC_FOUNDRY_RESOURCE
export ANTHROPIC_FOUNDRY_BASE_URL=https://gateway.example.com/anthropic
```

The flag equivalent is `--foundry-base-url`.